To cover a whole month, a developer at a meal-kit delivery company fires off a separate request for every week and stitches the Claude usage results together, juggling date ranges by hand.

Pagination removes that workaround. Both endpoints of the legacy Usage and Cost API, `/v1/organizations/usage_report/messages` and `/v1/organizations/cost_report`, support it. Send the first request for the full range. If the response has `has_more` set to `true`, repeat the request with its `next_page` value in the `page` query parameter, and continue until `has_more` is `false`.

```bash
# Previous response: "has_more": true, "next_page": "page_xyz..."
curl "https://api.anthropic.com/v1/organizations/usage_report/messages?\
starting_at=2025-01-01T00:00:00Z&\
ending_at=2025-01-31T00:00:00Z&\
limit=7&\
page=page_xyz..." \
  -H "anthropic-version: 2026-10-21" \
  -H "x-api-key: $ANTHROPIC_ADMIN_KEY"
```

These are Admin API endpoints for Claude Console organizations. The Usage and Cost Analytics API, in beta, is the one to pick for new integrations.